Can a bulk invitation script end up buying extra seats for a Claude Enterprise organization? It cannot. On a plan with a finite pool of purchased seats, an invite attempted with no seat free is rejected with a 400 error instead. The script has no way to choose a tier either, since each seat is assigned from the lowest tier with availability. Neither a seat nor a tier parameter exists on the Admin API's `POST /v1/organizations/invites`.